**Friendly phrases that assume a history the email doesn't show**

A line such as "great to hear from you again" implies an earlier exchange, and "hope the install went well" implies an outcome. If no prior thread exists, or nothing indicates that the install went well, those lines add context that was made up. Claude is told to keep that kind of invented background out of any reply it drafts in an owner's name. The prohibition is one of the drafting rules in the inbox-manager skill, which ships in Anthropic's Small Business plugin.